Delete Environment, a beta endpoint of the Claude API, can be called with curl against `https://api.anthropic.com`. The command sets the method with `-X DELETE`, puts the environment's ID in the URL, and authenticates by sending the API key as a bearer token in the `Authorization` header.

```bash
curl https://api.anthropic.com/v1/environments/$ENVIRONMENT_ID \
    -X DELETE \
    -H 'anthropic-version: 2026-10-21' \
    -H 'anthropic-beta: managed-agents-2026-04-01' \
    -H "Authorization: Bearer $ANTHROPIC_API_KEY"
```